Only some of the calls in a mixed Claude API response are yours to answer. Calls to server tools appear as `server_tool_use` blocks and are handled by the API, so your code builds nothing for them. With the Anthropic Python SDK, loop over the content and answer the rest, putting your tool's real output where the placeholder string is:

```python
tool_results = []
for block in response.content:
    if block.type == "tool_use":
        tool_results.append({
            "type": "tool_result",
            "tool_use_id": block.id,
            "content": "output from your tool",
        })
```

The deciding test is `block.type == "tool_use"`.